**I want some Claude Enterprise members to get their permissions from our groups. I assumed any key that can edit members can make that change. Is that right?**

Not quite. Role changes go through `POST /v1/organizations/users/{user_id}` in the Claude Enterprise Admin API, which can set one of two roles: `user`, a standard member, or `managed`, a member whose permissions come from the custom roles attached to their groups. You want `managed`.

The `write:members` scope is required for any role update, and it is enough for setting `user`. Changing someone to `managed` needs `write:rbac_groups` on the key as well.

In the Python SDK:

```python
client = anthropic.Anthropic()

user = client.organization.users.update("user_01AbCdEfGhIjKlMnOpQrSt", role="managed")

print(f"role: {user.role}")
```